**Q: My automated coding setup keeps stalling while it reflects over the Anthropic C# package to find member names. Better approach?**

Skip reflection and search the DLL's strings:

```
strings ~/.nuget/packages/anthropic/*/lib/*/Anthropic.dll | grep -i <term>
```

That is fast and enough to locate class and property names in the Claude API C# SDK. Write `Program.cs` with the names it finds and compile. A wrong member produces `error CS1061: 'X' does not contain a definition for 'Y'` within a few seconds, pointing at the mistake.

The stall has a known cause: the first compile of a `dotnet run` reflection probe is slow enough to be backgrounded in many environments, which leaves you polling. One limit of the search is that `strings` won't show snake_case wire names such as `stop_reason`.